A gym's Claude-powered workout planner is being tested on a model that the eval report's full viewer does not list in its built-in price table. The developer considers patching dollar amounts into every result row by hand.

The `/claude-api build-eval` layout has a simpler place for the rates. A `prices` map added to `.claude/hillclimb/<flow>/_state.json` supplies the input and output rates for models missing from the table:

```
prices: {model_id: {in, out}}
```

The viewer can then derive `cost_usd` from each row's `model` and `usage`, and the runner still computes no cost. For the cached tokens in `usage`, the eval cost recipe prices cache writes at 1.25× the input price. The price of a cache read differs by model, so it cannot be assumed from one fixed figure.